**I assumed Claude asks for my OK every single time it saves a portfolio during meeting prep. Is that how it works?**

Not quite. The `/pre-meeting` skill in Claude for Financial Advisors has Claude ask once per conversation for agreement to save a portfolio to the analytics platform (source 8 in the skill's numbering). The request is made plainly, before the first save, and it goes in the same message as any data question that is still open. If the advisor doesn't agree, nothing is saved and the prep document is written without the analytics. Claude's closing message then carries a fixed line: "[platform]'s risk and stress-test analytics aren't in this prep: they run only on a saved portfolio, and nothing was saved there without your OK."